A developer-tools startup alerts its leads whenever Claude's GitHub write access from Slack grows. An admin added a wildcard entry for a GitHub organization, yet the alert stayed quiet because the list of added repositories was empty.

This is expected in Claude Tag (API in beta, Claude Enterprise organizations only). When an `owner/*` entry is added to or removed from a Bundle, the `ccr_agent_proxy_profile_updated` Activity Feed event still has an item in `github_access_changes`, but that item names no repositories as gaining or losing write access. The change shows in `access_mode` and `previous_access_mode`, where `all` stands for `owner/*`.

In Python, with `event` as the parsed event:

```python
for item in event["github_access_changes"]:
    now = item.get("access_mode")
    before = item.get("previous_access_mode")
    if now == "all" and before != "all":
        print("owner/* added")
    elif before == "all" and now != "all":
        print("owner/* removed")
```